**Q: Which value marks Priority Tier traffic in Anthropic's reporting API?**

The value is `priority`, on the `service_tier` dimension. In the legacy Usage and Cost API for Claude Console organizations, call the usage endpoint with Admin API credentials and either filter or group by service tier. This request groups by it:

```bash
curl "https://api.anthropic.com/v1/organizations/usage_report/messages?\
starting_at=2026-02-01T00:00:00Z&\
ending_at=2026-02-08T00:00:00Z&\
group_by[]=service_tier&\
bucket_width=1d" \
  -H "anthropic-version: 2026-10-21" \
  -H "x-api-key: $ANTHROPIC_ADMIN_KEY"
```

Look through the daily results for the `priority` group. What you get is usage, not money. The cost endpoint, `/v1/organizations/cost_report`, has no Priority Tier costs, so searching it for them won't turn anything up.